One Claude API call may deserve five retries instead of the Anthropic PHP SDK's default of two. That number can be attached to the call alone:

```php
$result = $client->messages->create(
    maxTokens: 1024,
    messages: [['role' => 'user', 'content' => 'Hello, Claude']],
    model: Model::CLAUDE_OPUS_5_6,
    requestOptions: RequestOptions::with(maxRetries: 5),
);
```

An application that wants no retries by default sets zero when building the client:

```php
$client = new Client(requestOptions: RequestOptions::with(maxRetries: 0));
```

Both forms use `Anthropic\RequestOptions` and the option named `maxRetries`.